**Background programs that outlive Claude Code on a remote machine**

Ending Claude Code and Claude Desktop's `server` helper on a Linux or macOS remote machine doesn't account for programs that Claude Code left in the background during an SSH session. They are missing from the output of `pgrep -fl "$HOME/.claude/remote/"`, so that list alone can't confirm that they are gone. A separate look at the user's processes is part of the removal, and you end those you recognize as started by Claude Code. The command for that look is:

```bash
ps -u "$(id -un)" -f
```